**Shorter API errors in OpenTelemetry data**

Amara debugs failed requests by reading the API errors that Claude Code exports through OpenTelemetry. The errors used to quote passages from the conversation, and after an update those passages were gone. She first suspected that her collector was cutting them off.

The omission happens in Claude Code. Version 2.1.359 (January 5, 2027) changed OpenTelemetry API errors to leave out text that they quote from the conversation.

There is one exception: the quoted text stays when your settings record prompts, replies and tool content. Amara's settings don't record those, so her errors arrive without the quotes. A team whose settings do record prompts, replies and tool content still sees the conversation text in its API errors.